**Q: I've got a long test run going as a background Bash command in Claude Code, plus a background subagent. Do I need to wait for them to finish before I `/branch`?**

There's no need to wait. `/branch` copies the conversation so far and switches the running Claude Code process to write to that copy. Background subagents and background Bash commands that are in flight at that moment keep running.

What changes is where their results land. Their output appears in the new branch that you switched into, and the original session doesn't receive it. If you later go back to the original with `/resume`, the results of that test run won't be in its conversation, so look for them in the branch.